Whether to start an MCP server by hand before evaluating it depends on the transport. For Server-Sent Events (`-t sse`) and Streamable HTTP (`-t http`), the server has to be running first, because the evaluation only connects to it at the URL it is given. For a local server (`-t stdio`), the opposite holds: do not run it manually, since its process is launched and managed automatically. These three transports are the ones supported by `scripts/evaluation.py` in Anthropic's mcp-builder skill.